Custom Skills are Claude Skills that users define for specific workflows. Like any Skill, a custom one packages instructions, executable code and resources for Claude to load when relevant. Brand guidelines and financial models are typical examples. Custom Skills give an organization a way to package its own knowledge, including company workflows and best practices, and they complement the pre-built Skills that Anthropic maintains.